**I get that the bucket totals in the QuickBooks AP aging summary are off, but can't I at least use it to see which vendors we owe the most?**

No. Trap 6 of the QuickBooks report traps file in Anthropic's Small Business plugin says the accounts payable (AP) aging summary is not a source for anything, a ranking included, because its per-vendor totals are already net of credits. In the file's illustration, a vendor with USD 2.4M overdue and a USD 1.5M credit ranks at USD 911k. For what is overdue, what is due this week, what a vendor is owed and who is owed the most, skills are told to read `qbo_accounting_get_ap_aging_detail` and total the rows themselves: bills by due date, with credits kept apart and reported as credits.